**Merely listing the wait tool, with no async calls made yet: does that count as "using async tools"?**

Yes. A Claude Messages API request uses async tools if it has any one of three things: the wait tool, a running result (a `tool_result` with `status: "running"`), or a late result (a result that follows an earlier one for the same call). The wait tool qualifies without either kind of result, and either result qualifies without the wait tool.

The definition decides when certain 400 errors apply. For example, `does not support async tools` is returned when a request uses async tools and its model doesn't support them, so declaring the wait tool is enough to meet the first condition.